**Q: We're an Enterprise customer with customer-managed encryption keys. I assumed every admin feature came with our plan, so we can run Claude's in-product surveys, right?**

Not at the moment. Surveys, the short questionnaires that admins show to users inside Claude, are in beta and offered on Enterprise plans, so your plan is the right one. The encryption setup is the obstacle. For as long as surveys remain in beta, an organization that uses customer-managed encryption keys (CMEK) is excluded from the feature. Anthropic describes CMEK protections for surveys as coming soon. The beta is open to Enterprise organizations that don't use CMEK.